# Refactoring proposal: replace three homemade tools with Anthropic-schema tools

**Current state.** Our server-maintenance agent on the Claude API uses three tools whose schemas we wrote ourselves: `run_shell`, `patch_file` and `save_note`.

**Proposal.** Swap each one for the Anthropic-schema tool that covers the same operation. An Anthropic-schema tool is one whose schema Anthropic publishes and whose execution the application handles.

| Ours | Replacement | Operation |
|---|---|---|
| `run_shell` | `bash` | Running shell commands |
| `patch_file` | `text_editor` | Editing files |
| `save_note` | `memory` | Managing scratchpad memory |

The category has two more members, `computer` for controlling a desktop and `browser` for controlling a browser, which this agent doesn't need.

**Reason.** These schemas are trained-in. Claude has been optimized on thousands of successful trajectories that use these exact tool signatures. It therefore calls them more reliably than a custom tool that does the same thing, and it recovers from errors more gracefully. The published schema is the interface that the model already expects.

**What stays with us.** Execution does not move to Anthropic. All five tools are client-executed in exactly the way our own tools are: the response brings a `tool_use` block with Claude's request, our code runs the command or makes the edit, and we return the output in a `tool_result` block. We still maintain code that runs shell commands, edits files and stores notes, now written against the published schemas.

**The loop stays too.** Claude can't run our code, so each call remains a round trip in which Claude asks, we execute and report, and Claude continues. The loop that we already drive for user-defined tools serves Anthropic-schema tools as well.